# Worked Example: A Habitability Search Comes Back Thin

A clinic student runs the research-start skill from the legal-clinic plugin in Anthropic's claude-for-legal repository. The skill builds a roadmap of unverified research leads.

```
/legal-clinic:research-start "habitability defense to nonpayment eviction in [State]"
```

Suppose that CourtListener is a configured research tool and a query on whether heat qualifies as a habitability condition returns very few results. The skill's "No silent supplement" rule applies. Claude is instructed to say that the results are thin and to stop, and it may not fill the space with citations manufactured from web search or model knowledge without asking. The prescribed message is:

> "The search returned [N] results from [tool]. Coverage appears thin for [rule]. Options: (1) broaden the search query, (2) try a different research tool, (3) search the web — results will be tagged `[web search — verify]` and should be checked against a primary source before relying, or (4) stop here and flag the gap for your supervisor. Which would you like?"

Accepting lower-confidence sources is a call for the supervising attorney.

Whichever option is chosen, each suggested citation must show its origin. The few cases retrieved carry `[CourtListener]`, while other legal research connectors are marked `[Westlaw]` or with the MCP tool name. Anything recalled from training data is labeled `[model knowledge — verify]`. A citation from the case file or the supervising attorney is labeled `[user provided]`.

Finally, Claude is to close with the next-steps decision tree from `## Outputs` in CLAUDE.md, tailored to this roadmap. The defaults (draft the X, escalate, get more facts, watch and wait, something else) are only a starting point. The lawyer chooses the branch.